An IT administrator, Gabriel, proposes that the company's Model Context Protocol (MCP) client trust a server only if the server's replies carry an approved name. He plans to read that name from the result metadata key `io.modelcontextprotocol/serverInfo`, which identifies the server software with at least a `name` and a `version`.

MCP version 2026-07-28 advises against this. The server reports the value about itself, and the protocol does not verify it. Clients SHOULD NOT rely on it for security decisions, which weighs against Gabriel's allowlist. They also SHOULD NOT use it to change their behavior, so switching features on or off by server name is discouraged too. The key is intended for display, logging and debugging. Gabriel's client can show the server's name in its connection panel and record the version in logs for troubleshooting.